"Building an autonomous AI engineer: A Q&A with Cognition" is a customer interview that Anthropic published about Cognition, the maker of the AI software engineer Devin. Two Cognition leaders took part: Scott Wu, the CEO, and Walden Yan, co-founder and CPO. Their conversation covered three subjects, namely what makes autonomous agents fundamentally different from code-completion tools, how Claude's capabilities have shaped Devin's evolution, and what is ahead for software engineering.